**Lesson: how Okta token claims line up with a federation rule**

A federation rule in Workload Identity Federation (WIF) decides which identity tokens Anthropic will exchange for Claude API access. With Okta, each part of the rule's `match` block corresponds to a claim in the access token that Okta issues to a service app.

```json
{
  "name": "okta-pipeline",
  "issuer_id": "fdis_...",
  "match": {
    "subject_prefix": "0oa1b2c3d4e5f6g7h8i9",
    "audience": "https://api.anthropic.com"
  },
  "target": { "type": "service_account", "service_account_id": "svac_..." },
  "workspace_id": "wrkspc_...",
  "oauth_scope": "workspace:developer",
  "token_lifetime_seconds": 600
}
```

**The `sub` claim and `subject_prefix`.** For a service app using the `client_credentials` grant, Okta sets `sub` to the app's Client ID. Although the field name says prefix, pinning a single app means entering the whole Client ID and adding no `*` at the end. The rule above does exactly that.

**The `aud` claim and `audience`.** The Okta custom authorization server is configured with the audience `https://api.anthropic.com`, and its tokens carry that value. When the rule matches the same value, Anthropic refuses tokens minted for any other audience.

**Custom claims.** Additional claims are defined in the authorization server's **Claims** tab. A rule tests them with its `claims` map or with a `condition` written in Common Expression Language (CEL). They serve cases that call for finer-grained scoping.

These three checks, together with the practice of creating one rule for each service app, are the four ways to tighten an Okta rule. The governing principle is to lock `match` to the narrowest scope that still fits the use case.